Anthropic's "The Founder's Playbook: Building an AI-Native Startup" gives Claude the job of pressure-testing new feature ideas during the MVP (minimum viable product) stage. The guide takes it as certain that such ideas will surface while the product is being built. For each one, the founder uses Claude to check whether it is genuine signal from users or, in the Playbook's words, "founder enthusiasm dressed up as product thinking."